Inviting people to an app can be done in several ways with the Zoom Apps SDK (`@zoom/appssdk`). Particular participants are named by UUID in `sendAppInvitation`, everyone is covered by `sendAppInvitationToAllParticipants()`, the meeting owner by `sendAppInvitationToMeetingOwner()`, and an invitation dialog is shown by `showAppInvitationDialog()`. Sharing the app uses `shareApp()`. Together these five methods form the SDK's Meeting Action APIs.

```javascript
await zoomSdk.sendAppInvitation({ participantUUIDs: ['uuid1'], action: 'open' });
await zoomSdk.shareApp();
```